**Q: I assume `joinSession` in the Zoom Video SDK just hands back an error code, like `initialize` does?**

No. According to the Windows singleton hierarchy guide in the partner-built Zoom plugin (`anthropics/knowledge-work-plugins`), `joinSession(context)` returns an `IZoomVideoSDKSession*`, a pointer to the session object. These are the Level 1 session and lifecycle methods on the root `IZoomVideoSDK` object:

- `initialize(params)` returns `ZoomVideoSDKErrors`.
- `joinSession(context)` returns `IZoomVideoSDKSession*`.
- `leaveSession(end)` returns `ZoomVideoSDKErrors`.
- `addListener(delegate)` returns void.
- `getSessionInfo()` returns `IZoomVideoSDKSession*`.
- `isInSession()` returns bool.

Only `initialize` and `leaveSession` report a `ZoomVideoSDKErrors` value, while both `joinSession` and `getSessionInfo` give you the session.